Trying to reproduce a reported sandbox bug, a QA tester gets different results on his own machine and wonders whether he is matching the environment where it first appeared.

The report came from the openshell-policy reference in anthropics/claude-quickstarts, whose ISSUES.md lists problems found running it against NVIDIA OpenShell, the sandbox it uses for Claude Managed Agents tools. Unless an entry is marked otherwise, every issue was seen on OpenShell 0.1.2, with gateway, supervisor and sandbox images tagged `:0.1.2`, the docker compute driver, and the gateway running in a container with mTLS. The host was Docker Desktop 29.8 on Apple silicon, and the configuration was the one in `stack/openshell/`. To match the conditions, he lines up those versions, that driver and that configuration directory before comparing results.